The 4 cache breakpoint slots in a Claude Messages API request are shared between both forms of prompt caching. Each explicit breakpoint, a `cache_control` marker on a content block, takes a slot. The automatic breakpoint created by a top-level `cache_control` field takes one as well when the two forms are combined. If 4 explicit block-level breakpoints are already present, nothing is left for the automatic one, and the API responds with a 400 error.